# Handover notes for the next engineer on our Anthropic-managed Google Cloud deployment

Our services call Claude Models on Google Cloud (Anthropic managed). Some of our code looks unusual, and these notes give the platform rule behind each piece.

**Why the sandbox worker is hand-written.** Self-hosted sandboxes are in beta on this platform, and it supports neither `ant beta:worker` nor the SDK worker helpers. Our worker therefore talks to the Environments Work endpoints directly. Do not look for an environment key, because authentication uses Google Cloud credentials. Its sessions have no access to memory stores.

**Why SDK versions have floors.** User profile calls need the latest SDK client or the organization-level base URL. Five older clients send them to the workspace URL and fail: PHP before 1.3.0, C# `Anthropic.GoogleCloud` before 1.0.1, Java before 3.3.0, TypeScript `@anthropic-ai/google-cloud-sdk` before 1.1.1 and Python before 2.3.0. Two others break differently. Ruby before 2.3.0 raises `NotImplementedError`, and Go before 2.3.0 offers only `client.Beta.UserProfiles`.

**Why the profile module has no delete function.** The platform supports creating, retrieving, listing and updating user profiles. The documentation does not list delete for this platform, so we never built on it.

**Why `eager_input_streaming` sits behind a switch.** Fine-grained tool streaming is supported here. The guidance is to leave `eager_input_streaming` off if it returns a 400, and the switch lets us stop sending it without touching other request code.